**Empty constructor on `AnthropicClient`: where do the credentials come from?**

From the environment. In the Anthropic C# SDK, the parameterless form looks for credentials on its own:

```csharp
using Anthropic;

AnthropicClient client = new();
```

Three sources can supply them:

- the `ANTHROPIC_API_KEY` environment variable,
- the `ANTHROPIC_AUTH_TOKEN` environment variable,
- a profile created by running `ant auth login`.

Nothing has to be passed in code when one of these is set up on the machine. For local development against the Claude API, this default form is the preferred way to create the client. Keep the key out of your source files: do not hardcode it as a string literal in `Program.cs` or anywhere else in the project.